**The organization-wide configuration page as a source of older group settings**

The organization-wide configuration page, at `https://claude.ai/admin-settings/claude-code/managed-settings/org-wide`, is where to look for the Claude Code server-managed settings from when a group used the organization-wide configuration. An admin on an Enterprise plan opens that page, picks an older version from its version menu if one is needed, and copies the settings into the group's own configuration. Copying is the right action for this purpose. Clicking **Restore this version** on the organization-wide page changes the organization-wide configuration itself.